Confirmed changes, for example fulfilling orders or updating Shopify inventory and products, are made on five platforms by the Windsor.ai for E-commerce plugin for Claude: Shopify, Amazon Seller Central, WooCommerce, Klaviyo and Google Merchant Center. That is the job of the `ecommerce-manage` skill. Reporting, ranking, comparing and trending performance spans those five plus BigCommerce, six in all, and belongs to the `ecommerce-insights` skill.